`sandbox.credentials.envVars` can appear in any Claude Code settings file: user (`~/.claude/settings.json`), project (`.claude/settings.json`), local (`.claude/settings.local.json`) or managed settings deployed by an organization. One exception applies: Claude Code drops `mask` entries found in the project and local files. The arrays from every settings scope that the session loads are merged into one list. When a variable shows up with both `"deny"` and `"mask"`, Claude Code applies `deny`.